# Mock Interview: Fix This Skill Header on the Whiteboard

The interviewer wrote out the YAML frontmatter of a `SKILL.md` file, which defines an Agent Skill on Claude Platform. The Skill analyzes Excel files.

```yaml
name: Claude_Tools
description: I can help you process Excel files
```

**Interviewer:** Start with the first line.

**Candidate:** A `name` allows lowercase letters, numbers and hyphens only, so the capitals and the underscore must go. Fixing those gives `claude-tools`, which still fails, because `claude` is a reserved word. `anthropic-helper` would have the same problem.

**Interviewer:** Your replacement?

**Candidate:** `analyzing-spreadsheets`. That is gerund form, verb plus -ing, which Anthropic suggests considering because it clearly describes the activity. `testing-code` and `writing-documentation` follow the same model.

**Interviewer:** Would "You can use this to process Excel files" repair the second line?

**Candidate:** No, it swaps first person for second, and both are to be avoided. The `description` is injected into the system prompt, and an inconsistent point of view can cause discovery problems. Third person is the rule, as in "Processes Excel files and generates reports".

**Interviewer:** `Processes data` is third person. Is it good enough?

**Candidate:** The voice is fine, but it is too vague, just like `Does stuff with files`. I would list concrete actions and then the terms that should trigger the Skill:

```yaml
name: analyzing-spreadsheets
description: Analyze Excel spreadsheets, create pivot tables, generate charts. Use when analyzing Excel files, spreadsheets, tabular data, or .xlsx files.
```